Enterprise Frontier Safeguards (EFS) is an Anthropic program that is currently in beta. A customer's access to it falls under that customer's agreement with Anthropic. Examples of the terms involved are the Internal use only terms, the Commercial Terms of Service (https://www.anthropic.com/legal/commercial-terms), and the Service Specific Terms (https://www.anthropic.com/legal/service-specific-terms). Companies that use Claude inside a vendor's product can apply for EFS from a link that the vendor gives them.